**Changing the MCP Inspector's saved servers without connecting**

A script that maintains the list of named servers saved by the MCP Inspector, called the catalog, can do so with no MCP server running, because catalog writes involve no connection. The MCP Inspector CLI offers this through three `--method` values: `servers/add` for a new entry, `servers/edit` for an existing one, and `servers/remove` for deletion. They work on the writable catalog only and are refused with `--config`.

```bash
mcp-inspector --cli --method servers/remove --server my-server
```